A portfolio manager looking at a smooth ten-year sales chart asks where the reported numbers stop and the forecasts begin. The revenue-by-product stacked area chart in Task 4 of the initiating-coverage skill, from Anthropic's anthropics/financial-services repository, marks that boundary on the chart itself. A dashed gray vertical line separates historical years from projected ones, and a gray label sits beside it.

```python
ax.axvline(x=2024, color='gray', linestyle='--', linewidth=1, alpha=0.5)
ax.text(2024.2, ax.get_ylim()[1]*0.95, 'Projected →',
        fontsize=9, color='gray', ha='left')
```

In this example the line falls at x=2024. The text starts at 2024.2, just right of the line. Its height is `ax.get_ylim()[1]*0.95`, which is 95% of the upper y-axis limit, so "Projected →" lands near the top of the axis.